**CLAUDE.md loading at launch in Claude Code**

`CLAUDE.md` and `CLAUDE.local.md` are the markdown files that give Claude persistent instructions in Claude Code, with the `.local` file holding private per-project preferences. When a session launches, Claude Code loads both from the current working directory and from the directories above it. The filesystem root is an exception, because Claude Code skips it while checking parent directories. For a session started in `/app`, the instructions belong in `/app/CLAUDE.md` instead of `/CLAUDE.md`.